**Q: Finance wants a number. How much cheaper is it to send our nightly summaries through Claude's batch endpoint, and are any tokens excluded?**

The figure is 50 percent. The Message Batches API, which processes Messages requests asynchronously, discounts all usage by half compared to standard API prices. Input tokens, output tokens, and any special tokens are all covered, so the discount holds whether your summaries are heavy on reading or on writing.

As an illustration, usage that would cost $200 at standard API prices costs $100 when batched. The tradeoff is timing: responses aren't immediate, and a batch might take up to 24 hours, although most finish in less than 1 hour.